A grant-writing assistant built on Managed Agents keeps a weekly count of tasks that Claude declined. The count looks low next to what users report. The counter reads only `stop_details.type`, and an earlier version read only `stop_reason.type`.

Either field alone can miss a streaming refusal, which is a turn stopped by a safety classifier. On the `session.status_idle` event, a refused turn can report `stop_reason.type` as `"end_turn"`, and a refused turn can have `stop_details` set to `null`. The rule is to read both fields and count `"refusal"` in either one. This Python function takes the event as parsed JSON:

```python
def was_refused(event):
    if event["stop_reason"]["type"] == "refusal":
        return True
    details = event.get("stop_details")
    return details is not None and details["type"] == "refusal"
```

Streaming refusals in Managed Agents are in beta, always on, and listed for the Claude API and Claude Platform on AWS.